**Parsing responses where sandbox output comes later**

A parser that expects each sandbox call in a Claude API response to be followed by its output will break on some turns. The output is absent whenever Claude has called a client tool (one the application runs itself) together with the code execution tool. The parser should answer the client tool calls first and look for the code execution result in a subsequent response. That result is delivered once the client tools' `tool_result` blocks have been sent back.